To limit a search of federal documents to one agency, a date range or one kind of document, a query can carry filters. An agency is selected with `conditions[agencies][]=<slug>`, a starting publication date with `conditions[publication_date][gte]=<YYYY-MM-DD>`, and a document type with `conditions[type][]=` set to RULE, PRORULE, NOTICE or PRESDOCU. These parameters belong to the Federal Register API at `https://www.federalregister.gov/api/v1/documents.json`, as described in the reg-feed-watcher catalog of Anthropic's regulatory-legal plugin. Its documentation is at federalregister.gov/developers/documentation/api/v1.